**`context.member` in a computer toolset `confirm` callable**

`context.member` gives a `confirm` callable the name of the tool about to run. A Python driver for Claude's beta computer toolset needs that callable whenever `type` or `key` is enabled. The driver instance opens in a `with` block and goes into the tool runner's `tools` list, and iterating the runner advances the loop. `MyDesktop`, `display`, and `ask_user` are your own code.

```python
client = Anthropic()
with MyDesktop(
    display,
    confirm=lambda context: ask_user(f'Allow the "{context.member}" tool?'),
) as desktop:
    runner = client.beta.messages.tool_runner(
        model="claude-opus-5-6",
        max_tokens=1024,
        tools=[desktop],
        messages=[
            {"role": "user", "content": "Open the calculator and compute 17 * 23."}
        ],
    )
    for message in runner:
        print(message)
```